A team building a personal-assistant app for freelancers wants each customer's connected-tool logins kept apart, and has been tracking them in a spreadsheet keyed by its own user IDs. Claude Managed Agents, reached through the Go SDK's `client.Beta` namespace, offers vaults for this: a vault is a container for the credentials an agent uses with MCP servers. The team can create one for a customer like this:

```go
vault, err := client.Beta.Vaults.New(ctx, anthropic.BetaVaultNewParams{
    DisplayName: "Alice",
    Metadata:    map[string]string{"external_user_id": "usr_abc123"},
})
if err != nil {
    panic(err)
}
```

`DisplayName` is an ordinary Go string with no `anthropic.String` wrapper. `Metadata` is a `map[string]string`, so an entry such as `external_user_id` links the vault to the app's own record of that person. The returned `vault.ID` is what later calls use to add credentials and to attach the vault to sessions.